Piotr writes software for a furniture retailer. On a product page, the reviews panel sits somewhere far down, and he wants it brought on screen without guessing how far to move.

The browser toolset of the Claude Messages API includes `scroll_to`, a tool that scrolls an element into view. Its `target` is a `BrowserRefTarget`, which has `type: "ref"` and a `ref` string such as `"ref_7"`. That string is an element reference returned by an earlier `read_page` or `find` result. If the reviews panel was returned as `ref_7`, the input is:

```json
{
  "target": { "type": "ref", "ref": "ref_7" }
}
```

The similarly named `scroll` tool works differently. It scrolls at a viewport position, and its `target` must be a coordinate target with `x` and `y` values. Since Piotr knows the element and not the distance, `scroll_to` is the match.